At a software company, the senior attorney who used to receive urgent intellectual property (IP) matters has moved to another team. The legal operations manager needs to put a new name in her place in IP Legal, the IP plugin from the Claude marketplace, and does not want to go through the entire setup again for one edit.

IP Legal records how a user works in a practice profile, which its `cold-start-interview` skill writes after interviewing the user. For a smaller update there is the `customize` skill. It offers guided customization of the IP practice profile, so the user can change one thing without re-running the whole cold-start interview.

The manager uses `customize` to adjust the escalation contacts. Other parts that the skill can adjust include risk posture, portfolio scope and brand protection strategy.